If Anthropic's Python async tool loop tutorial program ends without a test report, its last output points to the remedy. An exit with a 400 error from the Claude Messages API comes with a message, and the documented async tool errors are the place to find that message. A printed line saying that Claude stopped early at the token limit calls for a larger limit than the tutorial's 1024 in `client.messages.create`, followed by a rerun. That line is `Claude stopped early: max_tokens`, and the parameter to raise is `max_tokens`.